Some Claude features reach users ahead of general availability, while they are still evolving. Anthropic flags these early offerings so that people know what they are using, and it has two labels for the job because such features are not all at the same stage of development. The labels are research preview, for the earlier stage, and beta, for the later one.